**How do I upload a PDF to Claude from Java and get its ID?**

Use the Files API through the Anthropic Java SDK (version 2.56.0 or later, with no beta header). Build a `FileUploadParams` that points at the file and hand it to `client.files().upload(...)`:

```java
import com.anthropic.models.files.FileMetadata;
import com.anthropic.models.files.FileUploadParams;
import java.nio.file.Paths;

FileMetadata meta = client.files().upload(
    FileUploadParams.builder()
        .file(Paths.get("/path/to/doc.pdf"))
        .build());
```

The call returns a `FileMetadata` object describing the uploaded file. Calling `meta.id()` gives you the file's ID, which is the value you use afterwards to reference the document from a message sent to the Claude API.